**Q: Our network team tightened the firewall around our key management service, and now Claude calls say the request "was blocked by its network access controls." The key looks fine. What do I ask them to change?**

Ask them to allow Anthropic's published IP addresses in the key management service's network rules. The error you're seeing is `cmek_key_network_blocked`, a 400 error for customer-managed encryption keys (CMEK). It appears when network access controls on the service, such as a KMS firewall or an IP allowlist, stop Anthropic's request.

Your impression of the key may well be right: with this error the key itself might be healthy, and the block is at the network layer. If the team confirms that the rules already permit those addresses and the configuration looks correct, contact Anthropic support.